While testing a Kotlin weather lookup for his hiking-guide business, Tomas notices that it sometimes gets called with no state code. His stopgap returns the text "oops", which looks just like a successful answer.

The Model Context Protocol (MCP) Kotlin SDK has a way to mark a failure. A tool handler, the lambda given to `server.addTool`, returns early with a `CallToolResult` whose `content` holds a `TextContent` message explaining the problem and whose `isError` is `true`. The labeled return `return@addTool` leaves the lambda at that point:

```kotlin
val state = request.arguments?.get("state")?.jsonPrimitive?.content
    ?: return@addTool CallToolResult(
        content = listOf(TextContent("The 'state' parameter is required.")),
        isError = true,
    )
```

When `state` is null, the handler stops there and reports the missing parameter as an error. When it is present, execution carries on to the code that fetches the alerts.